Customer call logs can be turned into topics, action items and summaries, and complex issues split into manageable steps, by a Claude model fine-tuned for support work. Eric Davis, as quoted by Anthropic on July 10, 2024, said: "The fine-tuned model now efficiently generates topics, action items, and summaries from customer call logs, and breaks down complex customer issues into manageable steps for better problem-solving." Davis was speaking for the South Korean telecommunications operator SK Telecom.